Receiving Claude in Microsoft's Researcher agent when the rollout started on September 24, 2025 required two things of a customer: a Microsoft 365 Copilot license and an opt-in. People who wanted to build agents could also opt in and try Claude in Copilot Studio. Both routes ran through Microsoft's Frontier Program.